When a plugin catalog sits on your own disk, Claude Code can register it from either the folder containing `.claude-plugin/marketplace.json` or that JSON file directly, by absolute or relative path. One trap applies to relative paths: text shaped like `name/name` is interpreted as a GitHub repository, so the path needs a leading `./` or `../`. A command such as `/plugin marketplace add ./my-marketplace` adds this kind of source, a local directory or file marketplace.